The `diagnostics` object decides whether the Claude Messages API stores a cache diagnostics fingerprint, a summary of hashes and token-count estimates used to compare a request with the next one. Omit the object and no fingerprint is stored. Include it and the fingerprint is keyed by the response `id`, scoped to your organization and workspace, and expires after a short period. This Python call opts in:

```python
client = anthropic.Anthropic()

response = client.beta.messages.create(
    model="claude-opus-5-6",
    max_tokens=1024,
    cache_control={"type": "ephemeral"},
    messages=[{"role": "user", "content": "Summarize section 1."}],
    diagnostics={"previous_message_id": None},
)
```